Not every request to Claude Opus 4.8 needs the model's full capability, and a developer may prefer faster answers, fewer tokens and reduced cost for some workloads. The Claude API offers a graded control for making that exchange. It is called the effort parameter, and on Claude Opus 4.8 it runs from `low` through `medium`, `high` and `xhigh` up to `max`.